Before Claude can view a user's Scalable account information or place orders, the user has to authorise the connection. Once that is done, both abilities become available, according to the Scalable Capital plugin listing on claude.com, which also cautions that AI makes mistakes and that the user bears the risks of investing. The listing calls this authorised connection between the Scalable account and Claude Agentic Investing.